**What persistent profile exclusions are for in Anthropic Sandbox Runtime**

Persistent exclusions from the Windows profile read grant in Anthropic Sandbox Runtime (srt, alpha on Windows) are lasting choices meant for stores. A session's own `denyRead` or `credentials.files` paths should not be recorded this way. A recorded exclusion is protected in every session, and no session can then use a directory above it as a write root. If an earlier setup recorded such a path, a project's `.env` for instance, and a session is now refused its project directory, run the grant once more with the wanted list and `replaceExclusions: true`.